A marketing operations specialist named Leila has a Python script that drafts newsletter blurbs with Claude on Amazon Bedrock. She likes watching the draft appear live, and she also needs the whole blurb in one variable at the end.

Both goals fit in a single loop over the stream from Bedrock's `converse_stream` function. She starts with an empty string, keeps only the `contentBlockDelta` events (the ones holding generated text), prints each chunk, and appends it to the string:

```python
response = client.converse_stream(messages=messages, modelId=model_id)

text = ""
for event in response["stream"]:
    if "contentBlockDelta" in event:
        chunk = event["contentBlockDelta"]["delta"]["text"]
        print(chunk, end="")
        text += chunk

print("\n\nTotal Message:\n" + text)
```

The `print(chunk, end="")` call shows the text as it arrives without extra line breaks, while `text += chunk` builds the complete message that the last line prints.